**A new question before the local web server starts**

A front-end developer on Windows uses Code sessions in Claude Desktop, set up under her organization's configuration as a third-party (3P) deployment. She works in the Bypass permission mode, and her project's dev server used to start with no question. Now a prompt appears first, and she wonders whether her mode was reset.

The prompt is intended. Claude Desktop v5.1231.0, released on 2026-11-10, changed Code sessions on Windows under an organization's configuration to ask before starting a project's dev server in the Auto and Bypass permission modes. This matches what macOS and Linux do, so her colleagues on Macs see the same question. Switching from Bypass to Auto won't remove it; she answers the prompt to let the server start.